# Timeline of an RFQ in the `customer-inquiry-intake` Skill

This is the path of an RFQ (request for quote) with missing information through the `customer-inquiry-intake` skill of Anthropic's Claude for Manufacturing plugin.

**At intake.** The manufacturability check runs first, before questions go to the customer and before the bid/no-bid call. A job that cannot be built as specified surfaces before hours go into pricing it, and the plant avoids questioning a customer about a part it cannot physically make.

**Immediately after.** The recommendation is scored on what is known, without waiting for the customer. Most RFQs have at least one gap, so blocking on answers would stall nearly all of them, and an inquiry that sits unscored for a week is the kind that joins the unbid book, the inquiries that never get bid.

**While questions are open.** The recommendation is marked provisional and lists the specific unanswered questions that would change it. That list tells the estimator which reply to pursue.

**If the customer answers.** The reply counts as new source material. It goes back through extraction with its own source reference, and the recommendation is re-scored. The existing inquiry is revised and no new one is opened. When the answer reverses the recommendation, Claude is told to state the reversal plainly and give the reason.

**If the customer stays silent.** Once the configured interval passes, the inquiry surfaces as *stale*, carrying its provisional recommendation and open questions. Only its visibility changes, never its status: the skill does not cancel, decline, close or no-bid it. The estimator then quotes with exclusions or drops it deliberately. The reference file `bid-no-bid.md` describes silent aging-out as the single most common way an RFQ joins the unbid book.